**Renaming an external key from the shell**

To rename a CMEK external key config from a terminal, set `EXTERNAL_KEY_ID` and `ANTHROPIC_API_KEY`, then send a JSON body containing only the new name. Three headers accompany it: `Content-Type: application/json`, `anthropic-version: 2026-10-21` and an `Authorization` bearer header. This request hits the Claude API's Update External Key endpoint, which modifies just the fields it receives.

```bash
curl https://api.anthropic.com/v1/organizations/external_keys/$EXTERNAL_KEY_ID \
    -H 'Content-Type: application/json' \
    -H 'anthropic-version: 2026-10-21' \
    -H "Authorization: Bearer $ANTHROPIC_API_KEY" \
    -d '{"display_name": "prod-us-key"}'
```